Tenant, subscription, and Foundry resource are three of the Azure account identifiers that Microsoft passes to Anthropic for Claude in Microsoft Foundry. Anthropic receives them on each call, under both hosting options (Hosted on Azure and Hosted on Anthropic). The Foundry resource in the set is the one that the particular call went to. These three are among the identifiers that Anthropic receives and are not presented as a complete list.